**I like the Claude Console's session viewer, but I start everything from the `ant` CLI. Can I get that view for a Managed Agents session from the command line?**

Yes, with the `--web` flag on `ant beta:sessions connect`. That command arrived in version 1.32.0 of the `ant` CLI on September 10, 2026. By default it attaches your terminal to a Claude Managed Agents session, where you can follow the session live, send messages, and allow or deny tool calls that are waiting for approval. Passing `--web` serves the Claude Console's session viewer locally and opens the session there instead of in the terminal. If your CLI is older than 1.32.0, upgrade it to get the command.